A Claude Code plugin that installed successfully but seems to do nothing should have its state checked before anything is changed. The first question is whether the plugin is both installed and enabled. Inside a session, type `/plugin`, open **Installed**, and confirm that the plugin is listed and enabled. From the shell, the equivalent list adds version and scope for every plugin, with `Status: ✔ enabled` on those turned on, and it comes from `claude plugin list`.